**How to pull a timeline of Cowork availability and monitoring changes from the Claude Compliance API**

To see when Cowork was switched on or off, when cloud sessions were allowed, and when telemetry export changed, filter the Compliance API activity feed by type.

1. Call the list endpoint with `activity_types[]`, which cannot be combined with `exclude_activity_types[]`.

```http
GET /v1/compliance/activities?activity_types[]=org_cowork_enabled&activity_types[]=org_cowork_disabled&activity_types[]=org_cowork_remote_enabled&activity_types[]=org_cowork_remote_disabled&activity_types[]=org_cowork_otlp_settings_updated
```

2. Keep paging until `has_more` is `false`, because a page can hold fewer than `limit` activities while more remain.

3. Read the shared fields of each item in `data`. All five types include a non-optional `actor`, such as an `APIActor`, `UserActor` or `UnauthenticatedUserActor`. The fields `type`, `id`, `created_at`, `organization_id` and `organization_uuid` are optional, so handle their absence.

4. Label each entry by its type:
   - `org_cowork_enabled` and `org_cowork_disabled` record Cowork being enabled or disabled for the organization. They may carry `previous_value` and `current_value`, which are optional and hold a boolean or null.
   - `org_cowork_remote_enabled` shows that members gained the ability to run Cowork sessions in Anthropic-hosted remote environments, and `org_cowork_remote_disabled` shows that they lost it.
   - `org_cowork_otlp_settings_updated` (object `OrgCoworkOtlpSettingsUpdated`) shows that the organization's Cowork OpenTelemetry monitoring export settings were updated.

5. Expand the OpenTelemetry entries for detail. Each has optional before-and-after fields, prefixed `previous_otlp_` and `new_otlp_`, for `endpoint`, `protocol`, `resource_attributes` and `content_capture`. Export headers have no such pair and are reported through the single optional field `otlp_headers_change`.